**Linking trial objectives to endpoints in one table**

A protocol writer who needs to show each study objective beside its endpoints, with a short reason for choosing those endpoints, can use a three-column table headed Objectives, Endpoints and Justification for Endpoints. Primary, Secondary and Tertiary/Exploratory tiers each get their own rows, and each tier calls for a brief explanation of the endpoint choice. That layout is Section 3, Objectives and Endpoints, of `FDA-Clinical-Protocol-Template.md`, which ships with the clinical-trial-protocol skill in the anthropics/healthcare repository on GitHub.